A hiking assistant answers one question, yet its trace lists two message requests. The developer suspects a duplicate call, since her code invoked the Anthropic SDK's Messages tool runner just once.

The tool runner is the SDK helper that runs your tools and sends their results back to Claude, and two requests are expected here. In an OpenTelemetry trace with both SDK and Claude API tracing set up, the runner's span (a step in the trace) holds one client span per request, each with an API server span of the same name as its child:

```text
anthropic.messages.tool_runner
  anthropic.messages.create (CLIENT)
    anthropic.messages.create (SERVER)
  anthropic.custom_tool_use get_weather
  anthropic.messages.create (CLIENT)
    anthropic.messages.create (SERVER)
```

The first request ends once the model asks for the custom `get_weather` tool. The runner executes it, then sends a second request carrying the result, in which the model gives the final answer.